At the start of a conversation in claude.ai or the Claude desktop app, the full contents of a user's skills (directories of instructions, scripts, and resources) remain unread. Scripts and reference files stay closed until a skill's instructions point to them, and those instructions in `SKILL.md` are read only after a request fits the skill. What Claude has in view beforehand is a name and a single line for each skill. That line, which the request is matched against, is the skill's description.